The privacy-legal `use-case-triage` skill in Anthropic's claude-for-legal repository tells Claude to close its output with the next-steps decision tree defined under `## Outputs` in the plugin's CLAUDE.md file. The tree has five default branches: draft the X, escalate, get more facts, watch and wait, and something else. These are a starting point, not a lock-in, and Claude is to customize them to what the skill just produced. In the skill's words, "The tree is the output; the lawyer picks."